**`claude_code_oauth_token`**

`claude_code_oauth_token` is the Claude Code GitHub Action input for authenticating with a Claude subscription rather than a Claude API key. It takes an OAuth token stored as the `CLAUDE_CODE_OAUTH_TOKEN` secret, which you generate by running `claude setup-token` locally on a Pro, Max, Ultra, Team, or Enterprise plan. In a workflow written for API key authentication, this line takes the place of the `anthropic_api_key` line:

```yaml
claude_code_oauth_token: ${{ secrets.CLAUDE_CODE_OAUTH_TOKEN }}
```